**Q: Are host-executed custom tools in Claude Managed Agents strictly for HTTP APIs? I'd love for the agent to trigger a command-line program that only exists on my server.**

Command-line programs work too. The pattern fits anything that needs host-side authentication or host-side binaries, including the `gh` CLI, local eval scripts and third-party APIs.

The shape is the same each time. Declare a `type: 'custom'` tool on the agent with no credentials. Your orchestrator, the process reading the session's SSE stream, watches for `agent.custom_tool_use` with `evaluated_permission` equal to `'allow'`. It runs the program on your machine with whatever credentials that machine holds, then sends the output back as `user.custom_tool_result`. Only the step in the middle differs between an API request and a CLI invocation.